One mandatory place and one optional temperature scale are all the inputs that a simple weather lookup needs. In JSON Schema, that becomes an object with the following shape:

```json
{
  "type": "object",
  "properties": {
    "location": {"type": "string", "description": "City and state, e.g., San Francisco, CA"},
    "unit": {"type": "string", "enum": ["celsius", "fahrenheit"], "description": "Temperature unit"}
  },
  "required": ["location"]
}
```

The Claude API expects this schema under the key `input_schema`. Two more fields complete a user-defined tool: a `name`, here `get_weather`, and a `description`, here "Get current weather for a location".